A common kind of mistake is treating one finished task as proof of another. On Claude Models on Google Cloud (Google managed), an administrator might complete Google's enrollment steps, set up the buckets, and assume the project is now opted in. It isn't, because neither action does that. The setup guide supplied by the Anthropic account team is used for the step that follows bucket setup: opting the project in to Enterprise Frontier Safeguards (EFS), which is in beta.